An MCP server for the Claude Platform docs gives an agent live access to the platform's documentation through tools such as `search_docs` and `get_doc`. Using this docs MCP server is the recommended method whenever its tools are available in the session. A second method covers two cases: the server's tools are not available, or a call to one of them fails. In either case the agent requests the docs URL with a web fetch tool or `curl`, and it tries the fetch rather than assuming that access is blocked.